# Three settings that give feedback while you build with Claude in Python

An application built on the Anthropic Python SDK can give you feedback at three points: as you type, as requests go out, and in your observability platform. Each needs one piece of setup.

## 1. In the editor

Because the SDK's requests and responses are typed, your editor can offer auto-complete and show documentation while you write a call. VS Code users can also see type errors, which helps catch bugs earlier. Change the setting `python.analysis.typeCheckingMode` to `basic` to turn them on.

## 2. In the logs

The SDK writes logs through Python's standard library `logging` module, and the environment variable `ANTHROPIC_LOG` enables them. It takes one of two values:

| Value | What is logged |
|---|---|
| `info` | A line for each request |
| `debug` | The same, plus request bodies |

To select the more detailed level, run this command:

```bash
export ANTHROPIC_LOG=debug
```

Consider the contents before choosing `debug`. Request bodies contain your prompts, so those prompts land in the logs, and debug output can include credentials. Keep such logs private. If a per-request line answers your question, `info` supplies it without the bodies.

## 3. In traces

Tracing depends on OpenTelemetry. Have your application register an OpenTelemetry tracer provider, and from then on the SDK emits one span, a trace record, for each request that it sends. Those spans can be forwarded to your observability platform.